Creative projects that teams once could not attempt become feasible when the cost of a finished piece drops sharply. Before, even skilled teams often made one hero asset and stopped because the budget ran out before they could reach new sizes, languages or markets. Anthropic's customer story on Runway presents this widening of what teams can take on, driven by far lower production cost, as an effect of Runway Agent that goes beyond the hours it saves. Claude serves as that agent's reasoning layer.